**`policyHelper` in Claude Code**

`policyHelper` is a Claude Code settings key that runs an executable at startup to compute managed settings, the settings an organization deploys. Three sub-keys control it. `policyHelper.path` names the helper executable that Claude Code runs, `policyHelper.refreshIntervalMs` re-runs that helper in the background on an interval, and `policyHelper.timeoutMs` sets how long Claude Code waits for it. The parent key and all three sub-keys have managed scope, so they cannot go in user, project or local settings files.